**Q: First day with the Claude Platform `ant` CLI. What should a normal status readout look like after the browser login, and where do the files end up?**

Here is example `ant auth status` output for an OAuth sign-in under the `default` profile:

```text
Active profile:  default
Config dir:      ~/.config/anthropic
Profile config:  ~/.config/anthropic/configs/default.json
Credentials:     ~/.config/anthropic/credentials/default.json

Credentials
  (active) * Profile (user_oauth) [via active_config]       sk-ant-oat01-EXA...
...

Workspace
  (active) * Workspace                                      wrkspc_01... (Engineering)
```

The top block lists the configuration directory, the profile's config file and its credentials file. Those are the example's paths, and the default directory depends on your operating system. In the credentials row, `Profile (user_oauth) [via active_config]` appears with a token that starts with `sk-ant-oat01-`. The workspace row gives the `wrkspc_01...` ID followed by the workspace name, `Engineering` in this case.